Marcus leads a platform team and keeps a tally of how often Claude Code hands work to helper agents. His script appends one line per start, yet the log shows more lines than the helpers he remembers Claude launching.

The script is attached to `SubagentStart`, and that Claude Code hook covers more than first launches. It runs in three situations:

- Claude spawns a subagent with the Agent tool.
- Claude resumes a subagent.
- An in-process agent team teammate handles a new message, which triggers the hook each time.

A resumed subagent or a busy teammate therefore adds extra lines. The hook can run again for the same subagent, and its input includes `agent_id`, the subagent's unique identifier. If Marcus wants the number of distinct subagents, he can record `agent_id` on every line and count the unique values instead of the hook runs.